Access controls are one group of IT general controls (ITGCs) in the audit-support skill of Anthropic's finance plugin. The skill lists six. User access provisioning means new access requests require approval. De-provisioning means terminated users are removed in a timely way. Privileged access management restricts and monitors admin or superuser access. Periodic access reviews recertify user access on a defined schedule. Password policies cover complexity, rotation and lockout. Segregation of duties enforcement prevents conflicting access.